**Q: Credential webhook came in. Do I need a separate lookup to find which vault it belongs to?**

No, the payload already names the vault. In the Claude API's beta webhooks, every `vault_credential.*` event (`created`, `archived`, `deleted` and `refresh_failed`) includes two resource IDs in its data. The `vault_credential_id` field identifies the credential that triggered the event, and `vault_id` identifies the vault that owns that credential. The data also holds `organization_id`, `workspace_id` and `id`. That inner `id` is deprecated, so read the named fields instead.

In Python, with the payload already parsed from JSON into a dict called `event`:

```python
data = event["data"]
if data["type"].startswith("vault_credential."):
    credential = data["vault_credential_id"]
    owning_vault = data["vault_id"]
```